The follow-up request in the Claude API client tool loop is what an application sends once it has run the tools that Claude asked for. It has three parts:

1. The original messages.
2. The assistant's response, which contained the `tool_use` blocks requesting the tools.
3. A user message that holds the `tool_result` blocks with the tools' outputs.

Tool outputs therefore travel in a user message, placed in the same request as the earlier conversation and Claude's own tool-requesting turn.